**Claude Managed Agents: beta status and async tools**

Claude Managed Agents is a beta feature, and its beta header is `managed-agents-2026-04-01`. Async tools are one of its capabilities: with them, the agent calls its tools from scripts. A consequence for anyone who approves actions is that a call waiting on you does not put the session on hold. The agent, its other scripts and the same script's other calls can continue during that wait, although the server can delay a call.